Norwegian Bank Investment Management (NBIM), manager of Norway's sovereign wealth fund, took a "learning by doing" approach when it rolled out Claude. According to Anthropic's financial services guide to building autonomous AI agents, employees were encouraged to create projects and share best practices. NBIM also established clear principles around data confidentiality levels and security assessments, ensuring that AI tools could be used safely with sensitive financial data.